**Q: I've built reconciliation pipelines for years. In Anthropic's design, I assume the agent fetches the files and code does the actual matching. Correct?**

Yes, that is how Anthropic's guide "The AI Investment Firm" splits the work in its reconciliation use case. A scheduled agent pulls files from prime brokers, administrators, exchanges and custodians, or it pulls on-chain balances. Code then matches the positions, trades and cash. The agent comes back in afterward for the breaks, the items that failed to match: for each one it looks at how similar breaks were resolved before, opens a case, and drafts the follow-up.